**Picking a Sonnet for mid-chat instructions on Amazon Bedrock**

*Which Sonnet, and can I use Managed Agents for it there?*

Claude Sonnet 5.5, through the Messages API. Amazon Bedrock lists mid-conversation system messages (`role: "system"` entries inside `messages`) for the Messages API only, on Claude Fable 5 and 5.1, Claude Mythos 5 and 5.1, Claude Opus 4.8, 5 and 5.5, Claude Sonnet 5.5, and Claude Haiku 5.5.

Four models that have the feature on the Claude API are missing from that list: Claude Sonnet 5.6, Claude Opus 5.6, Claude Fable 5.2 and Claude Mythos 5.2.

Confirm which Bedrock offering you use. Amazon Bedrock (`bedrock-runtime`) is a separate listing that does include those four models, through InvokeModel only and not Converse.